**How Claude resumes earlier reasoning**

For Claude to keep its earlier reasoning across turns of a Messages API conversation, the complete thinking has to travel back to it, even though the developer sees only a summary or nothing. Each thinking block therefore carries the full thinking in encrypted form, in a field named `signature`. Adding the whole response to `messages`, with its thinking blocks unchanged, lets Claude pick that reasoning up in a later turn.